A vineyard group's developer maintains a hand-typed lookup sheet that turns opaque IDs into colleagues' names for a Claude Enterprise security summary. Every new administrator means another manual edit.

The IDs come from `attested_by` in the Compliance API Security posture response (`GET /v1/compliance/organizations/{organization_id}/security_posture`). That object identifies the person who attested to a control with a `type` of `user_actor` and a `user_id` beginning with `user_`. It carries no name and no email address.

List organization users replaces the sheet: it gives the name and email address of each current member, so the tool can match on the user ID. Someone who is no longer a member will not be covered, and the summary needs a fallback such as showing the ID. The same `user_id` appears as the `actor`'s `user_id` on the attestation activity, which lets the tool connect a control to that recorded activity.